Dream cost in Claude Managed Agents depends on two properties of the input sessions: how many there are and how long they run. The relationship is roughly linear in both. A dream, available in research preview, accepts a memory store plus 1 to 100 past sessions and produces a curated output memory store. Because spending rises with the amount of transcript supplied, the recommended practice is to begin with a small batch of sessions, check whether the curation quality is satisfactory, and only then move to larger batches.